**Q: Writing tickets for a Claude Sonnet 4.6 to Claude Sonnet 5.6 move. Beyond the steps every model shares, what goes on the board?**

For Messages API code on Claude Sonnet 4.6, add these tickets:

* Replace thinking budgets with an effort level.
* Replace forced tool use with `auto` and strict tools.
* Remove sampling parameters, such as `temperature`.
* Replace any advisor that the model rejects, and expect encrypted advice.
* Limit batch requests to 128,000 output tokens.
* Replay stored conversations through the account that produced them.
* Budget for more text and image tokens, and update any code that rescales image coordinates.

Two more depend on your setup. Replace regional endpoints if you call the model through Claude Models on Google Cloud (Google managed), and plan capacity without Priority Tier if you have a commitment.